A visit devoted to ongoing management of a single serious or complex chronic condition may carry the complexity add-on next to its office evaluation and management (E/M) code. Otherwise the limit is one E/M code for each encounter, whether the visit was office, emergency, observation, inpatient or a consultation, and the exception is a separately identifiable service that the note documents. Both instructions to Claude come from `procedure-coding`, a skill Anthropic published in its anthropics/healthcare GitHub repository.